**Q: Simplest curl for per-user Claude activity? And will any API key do?**

Not any key. The Claude API's List User Activity endpoint is available to organizations on a Claude Enterprise plan, and the API key must have the `read:analytics` scope. With such a key in `ANTHROPIC_API_KEY`, send it as a Bearer token in the `Authorization` header:

```bash
curl https://api.anthropic.com/v1/organizations/analytics/users \
    -H 'anthropic-version: 2026-10-21' \
    -H "Authorization: Bearer $ANTHROPIC_API_KEY"
```

That issues `GET /v1/organizations/analytics/users`, which returns activity metrics for each user in the organization, sorted by email address.